Accepting an invite to a Claude Team plan brings up a prompt about what to do with an existing personal account, but that isn't the only opportunity to move it. Members of both Team and Enterprise plans can begin the migration later, whenever they choose after joining. They need to be in the organization account to begin; from the personal account, clicking one's initials or name in the lower left corner allows a switch. The migration is then started from Settings > Account.